A developer who wants to work with Claude Managed Agents from a terminal can send raw HTTP requests or use a command-line tool, and the launch-your-agent skill's API reference treats the two as equivalent. The raw route is curl. The tool is `ant`, which `brew install anthropics/tap/ant` puts on the machine. For code written in Python or TypeScript, the reference states that the SDKs are an exact mirror of both, with each call shaped like this:

```
client.beta.<resource>.<verb>
```